New contributors to an open-source flashcard generator paste the quick-start snippet from its README, install `anthropic` 1.x, and find that the example no longer runs. The snippet asks Claude one question by wrapping it in two imported marker constants:

```python
from anthropic import AI_PROMPT, HUMAN_PROMPT

prompt=f"{HUMAN_PROMPT} Why is the sky blue?{AI_PROMPT}"
```

Those constants were part of Text Completions, which the `anthropic` Python SDK 1.x removes. The Messages API marks the speaker with a `role` field instead, so a single-turn prompt becomes a list holding one `user` message whose content is just the question. The import line is deleted, and the call goes to `client.messages.create()`:

```python
message = client.messages.create(
    model="claude-opus-5-6",
    max_tokens=256,
    messages=[{"role": "user", "content": "Why is the sky blue?"}],
)
```